**Deleting from a Google Cloud project**

Ravi works on data tooling at a university lab that uses Claude through Google Cloud and signs in with the `gcloud` command-line tool. A departing student's stored token has to be cleared from an agent's store.

On Google Cloud (Anthropic managed), the beta Delete a Credential endpoint is reached at `claude.googleapis.com`, and the bearer token is an access token printed by gcloud:

```bash
curl https://claude.googleapis.com/v1/projects/$ANTHROPIC_GOOGLE_CLOUD_PROJECT/locations/global/workspaces/$ANTHROPIC_GOOGLE_CLOUD_WORKSPACE_ID/invoke/v1/vaults/$VAULT_ID/credentials/$CREDENTIAL_ID \
    -X DELETE \
    -H 'anthropic-version: 2026-10-21' \
    -H 'anthropic-beta: managed-agents-2026-04-01' \
    -H "Authorization: Bearer $(gcloud auth application-default print-access-token)"
```

Ravi supplies four values: the project, the workspace ID, the vault ID and the credential ID. The shell runs `gcloud auth application-default print-access-token` inline and places its output in the `Authorization` header. The location segment of the URL is `global`.